**Doesn't every Claude Compliance API integration read our employees' chats? I only want access reviews.**

Not every one does. Torch Security's integration is read-only and never touches conversation content. It brings Claude Enterprise under identity governance by reading two things through the Claude Compliance API: the Claude org directory and the activity feed, which records user logins, admin actions, and configuration changes.

Torch correlates every Claude account to a real identity and runs access reviews. Those reviews flag out-of-band group grants (ones made outside SCIM), orphaned accounts, and dormant access. If your goal is to review who holds access to Claude Enterprise, that matches what Torch Security does.